Header or body? Code ported from Amazon Bedrock may put the end customer's user profile ID in a body field, but Claude Models on Google Cloud (Google managed) expects it in a header. You don't need to build that header by hand when using an SDK: install the newest release of the platform's client, supply the ID through its user profile argument, and the client adds the header itself. Its name is `anthropic-user-profile-id`.